Only two tokens separate the `tool_choice` cases on three older Claude models: the automatically included tool use system prompt measures 313 tokens under `auto` or `none` and 315 under `any` or `tool`, assuming at least one tool. The models are Claude Sonnet 4 and Claude Opus 4, both retired except on Claude Models on Google Cloud (Google managed), and Claude Opus 4.1, retired except there and on Bedrock.